**Q: How exactly is Error rate (30d) calculated for a Claude directory server? We get plenty of auth rejections and I want to know if they inflate it.**

They don't inflate it. **Error rate (30d)**, a beta metric in the Claude developer portal, is the fraction of the last 30 days' tool calls that either failed at the request level (a 5xx response or a timeout, for example) or returned an MCP tool result with `isError: true`. The card also shows the most common error types.

Tool calls turned away for authentication problems aren't counted as errors here, but they remain in the total that the rate is measured against. The health badge works differently: it counts auth rejections as request errors and excludes errors a tool returns in its own result.